An IT administrator named Mei Ling wants a table for her team showing each place a Bundle is attached in Slack and when it was attached. Before writing the output, she needs to know which fields she can read.

The `anthropic_beta_claude_tag_bundle_targets` data source in the Anthropic Terraform provider (public beta) puts its results in `items`, a read-only attributes list. Every item has five String attributes. `created_at` is the time the Bundle was attached. `id` identifies the Bundle Target, the record of that attachment. `slack_channel_id` and `slack_workspace_id` identify the Slack channel and Slack workspace the Bundle is attached to, and `type` is "slack_channel" or "slack_workspace".

```hcl
output "bundle_targets" {
  value = data.anthropic_beta_claude_tag_bundle_targets.example.items
}
```

Because `items` is read-only, Mei Ling reads it but does not set it.